**We pay for fast mode on our managed agent. Does it carry over to the next model by itself, and what if that model lacks it?**

It doesn't carry over. In Claude Managed Agents (beta), fast mode comes from `speed: "fast"` inside the agent's `model` field (`Speed` in C# and Go), and it runs at premium prices. An update to a new model replaces that whole field, so leaving `speed` out puts the agent on `"standard"`. To stay in fast mode, send `speed` as `"fast"` together with the new model's ID.

If the new model doesn't support a setting that you send, the API returns a 400 error and leaves the agent as it is, on its current model and settings.